The environment variable `ANTHROPIC_BASE_URL` is useful in the terminal that runs `ant` and harmful in the terminal that runs `docker compose up` for self-hosted Claude Managed Agents. With the value `http://127.0.0.1:8400`, Compose passes it along to the server, which then calls itself in place of the Claude API. The readiness check remains `degraded`, or every turn fails. To correct the development stack, switch to a terminal where the variable isn't set and run:

```bash
docker compose up -d
```